**I clicked Sign up for Claude Platform on AWS in the AWS Console. Am I finished, or is there more?**

That's the first of four phases, so three remain:

1. Sign-up on the Claude Platform on AWS service page in the AWS Console, which is where you are now.
2. Anthropic organization setup, at `platform.claude.com/partner-signup`, where you're redirected once sign-up completes.
3. Creating a workspace and recording its ID, which begins with `wrkspc_`.
4. Signing in to the Claude Console, where access is federated through AWS IAM.

The phases cross between AWS and Anthropic pages. Your Anthropic organization comes into existence only when you complete the second phase, and the AWS Console prompts you for a workspace after that.